# MCP hard freeze

Hard freeze is the Model Context Protocol (MCP) release milestone 1 month before a specification release, after which the specification changes only for critical fixes. A critical fix addresses either a critical security vulnerability or a defect in correctness or interoperability that blocks the release. Each fix follows the critical fix procedure, and more than half of the Core Maintainers must approve it in a recorded vote.